A cautious chief of staff, Omar, is handing off an analysis that draws on board decks and economic data from FRED. He wants to see how Claude intends to approach it before any work starts, so he can correct a wrong assumption early rather than after the chart is built.

In Claude Cowork, he gets that review by asking for it in the prompt. After the initial prompt, Claude may ask some questions, then it lists its steps and marks each one done as it works. To review the approach first, Omar asks Claude in his prompt to share its plan and wait for his OK, with a sentence such as:

```
Share your plan first and wait for my OK before you start.
```

He reads the plan, adjusts anything that looks off, and gives his approval.